A museum's digital team keeps a hand-edited spreadsheet of how staff use Claude: sign-ins on one tab, uploaded documents on another, settings changes on a third. The team's developer wants one automatic stream in its place.

Claude Platform offers this as the Activity Feed, an endpoint of the Compliance API at `GET https://api.anthropic.com/v1/compliance/activities`. It records activity across the whole organization in six areas: authentication, chats, files, projects, administration, and the platform. Her three tabs become one query, made with a key that carries the `read:compliance_activities` scope.

Entries arrive in reverse chronological order, so the most recent event sits at the top of the first page. When two activities share the same `created_at` value, the activity ID breaks the tie. The Compliance API has to be enabled for the organization first.